Troubleshooting a 400 error from Claude Fable 5.2 in an application that relies on computer use? Look at which tool the request declares. On the Claude API, and on every other platform apart from Amazon Bedrock, Claude Fable 5.2 rejects the earlier tool version, `computer_20251124`. When that declaration is the cause of the failure, swap it for the computer use toolset, whose name is `computer_toolset_20260801`.